**Q: When Claude builds a science lesson with the `k12-lesson-plan-creation` skill, where does the exit ticket go?**

It is the last phase of the Lesson Sequence. The skill, one of the agent skills in Anthropic's GitHub repository anthropics/k12-teacher-skills, has a science reference file, `references/science.md`, that sets this placement. An exit ticket is the closing check on what students learned that day, and the Lesson Sequence is the part of the plan that lays out the lesson's phases in order. The ticket gets its own phase header, and its content is pulled in under that header with this reference:

```
from_shared:exit_ticket
```

The content itself is stored in the lesson's `lesson.json` file as `shared.exit_ticket`.